Skip the usual `enabled = false` step before a Terraform channel removal in one situation: there, the Claude Tag API removes the channel with Claude still on, and it would refuse the setting change anyway. It likewise refuses new channel setups and Bundle attachments. That situation is a restricted compliance configuration, for example zero data retention. The Claude Tag API is a beta open to Claude Enterprise organizations only.